A software vendor sells a form-filling agent to insurance agencies. One customer buys through AWS, another through Google Cloud, and a third through Microsoft, so the vendor needs web interaction that is offered on all three.

The browser use tool, which lets Claude navigate, read, and interact with webpages in a browser that the vendor's application runs, is stable on each of these platforms:

- Claude API
- Amazon Bedrock
- Amazon Bedrock (bedrock-runtime)
- Claude Platform on AWS
- Claude Models on Google Cloud (Anthropic managed)
- Claude Models on Google Cloud (Google managed)
- Microsoft Foundry

All three customers are covered. The tool is requested through a `browser_toolset_20260801` entry in `tools`, and the vendor's application executes the calls against its own browser automation. Claude Managed Agents is a separate matter: the tool isn't currently available there.